**What makes one PDF cost more tokens than another**

Adding pages raises the total, and so does packing more words into them. A longer document brings more page images, since the Claude API converts each page into an image, while a wordier one brings more extracted text. Summing the text tokens and image tokens across all pages gives the PDF's token count, which thus depends on total extracted text and number of pages.